**Adding, reading and changing external keys from TypeScript (beta)**

At /v1/organizations/external_keys, a POST adds an external key to an organization and a GET returns the collection as a `BetaExternalKeysPageCursor`. At /v1/organizations/external_keys/{external_key_id}, a GET reads one key and a POST changes it. Adding, reading and changing each produce a `BetaExternalKey`. The matching beta methods in the Anthropic TypeScript SDK are `create`, `list`, `retrieve` and `update` on `client.beta.organization.externalKeys`.

```ts
client.beta.organization.externalKeys.create({ ...params })                // POST, collection path
client.beta.organization.externalKeys.list({ ...params })                  // GET, collection path
client.beta.organization.externalKeys.retrieve(externalKeyID)              // GET, key path
client.beta.organization.externalKeys.update(externalKeyID, { ...params }) // POST, key path
```